# Design note: what a Docker Compose rollback of self-hosted Claude Managed Agents must account for

Going back to an older release has consequences for stored secrets and for sessions that the newer release served. A rollback plan should cover both.

**Secrets.** If you added an encryption key during the upgrade, the old release can log `no encryption key is configured`. It needs that key, but a keyed server is unable to use secrets that are still unencrypted. The repair therefore has a fixed order: copy the `CMA_STORE__CREDENTIALS_ENCRYPTION_KEY` line from the new `.env` to the old one, stop the old stack with `docker compose down` in its directory, encrypt from the new directory, and only then redeploy the old release. The encryption step picks the binary for the machine's architecture and calls `reseal`:

```bash
docker compose up --build -d cma-server
docker compose exec cma-server sh -ec '
  case "$(uname -m)" in x86_64) plat=linux_amd64 ;; aarch64) plat=linux_arm64 ;; esac
  exec "/opt/cma-server/bin/$plat/cma-server" reseal -config /etc/cma-server/config.yaml'
```

A different message, `sealed under a different encryption key`, follows a key rotation. The old server needs the rotation's keys and a restart; they belong in the old `.env` on Compose and in the `cma-server-keys` Secret on Kubernetes.

**Sessions.** Releases 0.16.x and earlier can't always continue a session that the new release served, so plan on starting new ones. A session that returns `model_request_failed_error` on each turn becomes usable after the next upgrade. Its text is `The block is bound to a different conversation` on the Claude API and `the model request failed with status 400` with other providers. A session showing `unknown_error` is over for good.